Running code in a persistent container leaves state behind, and on the Claude API that container data can be kept for as long as 30 days. An organization with Legacy ZDR or EFS ZDR (the two zero data retention arrangements, the second in beta) gets no ZDR coverage for it, and HIPAA readiness does not extend to it either. The feature with this retention profile is the code execution tool, enabled by including `code_execution` in a `/v1/messages` request.